# Code review: a Claude Code theme with misnamed tokens

This custom theme for the Claude Code CLI was submitted as `~/.claude/themes/team.json`. Its `overrides` object maps color token names to values, and Claude Code ignores names it doesn't know, so two of these lines do nothing.

```json
{
  "name": "Team",
  "base": "dark",
  "overrides": {
    "claude": "#f59e0b",
    "indigo_FOR_SUBAGENTS_ONLY": "#4f46e5",
    "rainbow_purple": "#9333ea",
    "rate_limit_fill": "#f59e0b",
    "briefLabelYou": "#22d3ee"
  }
}
```

**`indigo_FOR_SUBAGENTS_ONLY` is not a token.** Subagents and parallel tasks each appear in one of eight named colors: `red`, `blue`, `green`, `yellow`, `purple`, `orange`, `pink`, or `cyan`. To give an indigo shade to a subagent defined with `color: blue`, put that value in `blue_FOR_SUBAGENTS_ONLY`.

**`rainbow_purple` is not a token either.** The rainbow gradient, which Claude Code applies to the word `ultrathink` in the prompt input when it can raise a turn's effort, has seven colors: `red`, `orange`, `yellow`, `green`, `blue`, `indigo`, and `violet`. The author probably wants `rainbow_violet`, and `rainbow_violet_shimmer` exists under the `rainbow_<color>_shimmer` pattern.

**`claude` changed without its shimmer.** `claudeShimmer` supplies the lighter tone in the spinner's animated gradient, so add it if the animation looks mismatched. The other shimmer tokens are `warningShimmer`, `permissionShimmer`, `promptBorderShimmer`, `inactiveShimmer`, and `fastModeShimmer`, none of whose base tokens this file touches.

**The last two lines are valid, and each has a counterpart.** `rate_limit_fill` colors the filled part of the meter in `/usage`, and `rate_limit_empty` colors the unfilled part. `briefLabelYou` colors the `You` label on the user's messages, and `briefLabelClaude` colors the `Claude` label on assistant messages.